**Q: I'm new to tiered lessons and a bit nervous about locking kids into groups. With the k12-lesson-differentiation skill's science plan, the groups can change later, right?**

Yes. The Tier Grouping part of the science teacher plan in Anthropic's `k12-lesson-differentiation` skill includes the note "Tier assignments are revisable — revisit after the formative check." Above that note, the plan has one bullet per tier, at most 15 words each, giving the placement signal for that tier. One sentence then states the evidence basis for the grouping. It either points to a prior CER (Claim, Evidence, Reasoning) exit ticket on a given Performance Expectation or says "Default profile applied — no FA data available", where FA means formative assessment.